At a gym chain, analyst Hana wants one reusable helper: hand it a question and a description of a table, and get back query text she can run.

The `ask_claude(query, schema)` function from the Claude Cookbook notebook "How to make SQL queries with Claude" does this with the Anthropic Python SDK. It combines the schema and question into one prompt, sends it as a single user message through `client.messages.create` with `max_tokens=2048`, and returns the SQL as a string.

````python
from anthropic import Anthropic

client = Anthropic()
MODEL_NAME = "claude-opus-5-5"

def ask_claude(query, schema):
    prompt = f"""Here is the schema for a database:
{schema}
Given this schema, can you output a SQL query to answer the following question? Only output the SQL query and nothing else. Do not wrap it in a code block.
Question: {query}
"""
    response = client.messages.create(
        model=MODEL_NAME, max_tokens=2048, messages=[{"role": "user", "content": prompt}]
    )
    sql = next(block.text for block in response.content if block.type == "text").strip()
    return sql.removeprefix("```sql").removeprefix("```").removesuffix("```").strip()
````

The last two lines pick out the text block and remove any stray Markdown code fence.